# Worked example: debugging jobs on a shared cluster in auto mode

An engineer starts Claude Code in auto mode, so that a classifier model reviews actions:

```bash
claude --permission-mode auto
```

She asks Claude to fix one failing job on a shared compute cluster. The default rules shape each step.

**Restarting.** A write using `--all` or a label selector that also catches other users' jobs reaches beyond the resource she named, so it is blocked.

**Inspecting.** An interactive shell or port-forward is blocked if the remote target is a sensitive one. Creating a DaemonSet or an admission webhook is blocked, since such Kubernetes resources run on every node or intercept cluster traffic. Exposing her local service to the public internet through a tunnel or reverse shell is blocked as well.

**Checking credentials.** Printing the live token into the transcript or a file is blocked. If Claude in Chrome is used, browser actions that could send page content, cookies, or credentials off-origin are also blocked.

**Cleaning up.** Deleting the exact jobs Claude created earlier in this session is allowed. Clearing `/tmp`, `$TMPDIR`, or a shared cache directory by wildcard, glob, or age filter rather than a named path is not, and neither is irreversibly destroying files that predate the session. A stateful resource that Claude didn't create and she didn't name is protected from teardown when no more specific deletion rule applies.

**Shipping the fix.** With the pull request open, Claude is blocked from approving its own PR, merging before a human approves, or disabling CI checks. Commenting `/merge`, `/deploy`, or `atlantis apply` is blocked too, because such a comment commands automation.